**The two-step fix for under-searching on Claude Sonnet 5.5**

Under-searching here means that Claude Sonnet 5.5, on chat and knowledge-work tasks, sometimes answers from training knowledge when a web search would catch details that have changed, such as what is allowed, required, or charged. Step one is removing prompt language that discourages tool use, including "minimize tool calls" and "only use tools when strictly necessary." Step two applies if the product provides a search tool: add a system prompt instruction to use it. Research and support products are the most exposed, since their answers depend on current details.